"Don't use default exports" tells Claude what to avoid and then stops, so the question of what to write in their place has no answer. "Use named exports, not default exports" supplies that answer and removes the room for misreading. The practice at work is naming the replacement: whenever you prohibit a behavior, state the alternative in the same rule. It applies to prohibitions written in CLAUDE.md, the file of rules and conventions that guides Claude in Claude Code.